Elena wants testers to be asked for a region and an API key when they add her remote MCP server. If she declares those inputs in her Server Card (the JSON description of the server), the MCP Inspector web client, since 2.21.0, turns each into a field under **URL Variables** or **Headers** during import:

- `isRequired` adds `*` after the label and keeps **Add Server** disabled until the field is filled.
- `isSecret` gives a masked field with a reveal toggle, and the preview is masked too.
- `choices` gives a select limited to those options.
- `default` pre-fills the field.
- A fixed `value` shows the header read-only, marked "(fixed by the card)".
- `format` number or boolean gives a number input or a switch, converted to the string form the remote expects.

Her region gets `choices`, and her key gets `isSecret`.